Two people working under a single operating system account already share the browser profile, saved sessions, and local files. If they reach the same Claude for M365 store, they also share uploaded skills, crash-detection records, conversation parts left by earlier add-in versions, and connector registrations, apart from registrations that hold organization and account IDs. Their conversations, memory notes, and Outlook writing style guide stay per user. A separate operating system account for each person is the recommended arrangement for Claude for M365, as for any browser-based tool.